The Validate External Key response in the Claude API's beta organization API is an object with three fields. `type` is always `"external_key_validation"`, which is also its default. `status` reports whether the encrypt/decrypt roundtrip against the KMS key succeeded, and `error` carries a message when it did not. An example response shows all three:

```json
{
  "error": "error",
  "status": "failure",
  "type": "external_key_validation"
}
```